Claims, damages, or liabilities can arise from an MCP server, plugin, app, Skill folder, or other software submitted to an Anthropic directory, or from the way users interact with it. The developer who submitted it has agreed to indemnify and hold Anthropic harmless from all of these, including ones merely related to the software. That agreement is given at submission, under the Anthropic Software Directory Terms.